**The top cause of `409 Conflict` in the Confluence Cloud API**

Anthropic's confluence-api skill, in the claude-tag-plugins repository, ranks one mistake as the #1 source of `409 Conflict` responses from the Confluence Cloud API: forgetting the version bump on an update. The requirement covers any PUT to a page, blog post, comment or property. A client reads the item, takes the version it received, adds one, and sends the result with the PUT in the field `version.number`.